The `anthropic-beta` header and curl's `--globoff` flag are the two additions that a raw call to Claude Platform's Usage and Cost Analytics API (beta) requires. The header's value is `analytics-usage-cost-2026-08-24`, and it goes on every request, including follow-up pages. The flag is there because parameter names such as `group_by[]` contain `[]`. A Console organization with an Admin API key in `ANTHROPIC_API_KEY` would write:

```bash
curl --globoff \
  "https://api.anthropic.com/v1/organizations/analytics/cost?starting_at=$START&group_by[]=workspace_id" \
  -H "x-api-key: $ANTHROPIC_API_KEY" \
  -H "anthropic-beta: analytics-usage-cost-2026-08-24"
```